**Q: Is the Agent SDK workshop's guided demo locked to Sonnet, or can I try the briefing agent on Opus?**

You can switch models. The guided demo in Anthropic's Agent SDK workshop, which uses the Claude Agent SDK for Python, starts out with `model="claude-sonnet-4-6"` in its `ClaudeAgentOptions`. Change the demo's `MODEL` setting to another model, for example:

```python
MODEL = "claude-opus-4-6"
```

Then re-run from the repo root with `./workshop demo`. If you have sub-agents enabled, note that a sub-agent's `AgentDefinition` can carry its own optional `model` override: the demo's researcher sub-agent is defined with `model="haiku"`.